**GitHub checks in `/ultrareview` and `/web-setup`**

`/ultrareview <PR#>`, the Claude Code command that takes a pull request number and launches a cloud session, was improved in version 2.1.248. Before launch it now checks that the GitHub account connected to the user's Claude account can access the repository, and it explains how to fix a problem, instead of failing after the cloud session starts. In the same release `/web-setup` began warning when the GitHub CLI token lacks the `workflow` scope, since pushes to very large repositories can be rejected without it.